**Form Design & Copy: the text it writes**

Form Design & Copy is an Automations.app plugin for Claude that writes the wording of website forms as well as designing them. Its marketplace listing gives five types of text: field labels, CTAs (calls to action), consent copy, validation errors, and thank-you messages. These belong to the copywriting half of the plugin, which the listing describes as conversion-focused.